**Giving Claude OAuth URLs without editing metadata documents**

An organization that wants Claude Enterprise to reach its authorization server over an MCP tunnel can leave its OAuth metadata untouched. Neither the authorization server's metadata nor the MCP server's protected-resource document has to change, because the endpoint URLs go into a setting on the MCP server's connector instead. Plan for one cost: a new connector is required, which means every connected member must reconnect. The setting that works this way is named **Tunnel OAuth configuration**.